Transcripts from Zoom Realtime Media Streams (RTMS) can drift between languages because Language Identification (LID), which switches language automatically, is on by default. To keep transcription in one fixed language, the zoom-rtms skill from the partner-built Zoom plugin (GitHub repository anthropics/knowledge-work-plugins) says to use two settings in the transcript media handshake, both added in the March 2026 protocol changes: `src_language` plus `enable_lid: false`.